**Where does Claude look to verify a drawing revision before a quote goes out?**

The `supplier-quote-request` skill in the Claude for Manufacturing plugin lists four places to check:

1. **The drawing file itself**, using the title block rather than the filename.
2. **The document library**, through M365 metadata or the library's own record.
3. **The ERP item master**, at the location set in the profile's `### ERP scope` section.
4. **The current demand**, meaning the revision that open purchase orders and sales orders were placed against.

The skill's blocking rule turns on the second and third: when the document library and the ERP item master disagree, Claude is told to stop. The order check adds evidence, as in the skill's sample report, where open demand on PO-8841 had been placed against Rev B.